**The `matter.md` template**

`matter.md` is the file that describes one matter, or client engagement, in the matter-workspace skill of Anthropic's employment-legal plugin (claude-for-legal repository). Its template opens with a work-product header, which differs by role according to the plugin configuration. After the title come four fields:

```markdown
**Slug:** [slug]
**Opened:** [YYYY-MM-DD]
**Status:** active
**Confidentiality:** [standard / heightened / clean-team]
```

Six headings follow in order: Parties, Matter type, Key facts (2–5 sentences), Matter-specific overrides, Related matters, and Notes on confidentiality.